**We have `code.example.com`, `eu.code.example.com`, and a mirror on port 9443. How many allowlist entries does self-hosted Claude Managed Agents need?**

Three. The setting `git.allowed_hostnames` (`CMA_GIT__ALLOWED_HOSTNAMES`) names the Git hosts that a session's repositories can be on, and it matches hostnames exactly. Wildcards aren't supported, and `code.example.com` doesn't cover `eu.code.example.com`, so each gets an entry.

A bare hostname allows port 443. An entry that names a port allows that one port, so write the mirror as something like `mirror.example.com:9443`. There's no default list: while the setting is unset, the self-hosted server accepts no repositories from any host.